**Timeline: the first billing cycle on Claude Platform on AWS**

This sequence follows an account from sign-up to its first invoice. Claude Platform on AWS is operated by Anthropic and billed through AWS Marketplace in Claude Consumption Units (CCUs), the unit in which usage is invoiced.

**Before sign-up.** A company that already holds an Amazon Bedrock private offer talks to its Anthropic or AWS account representative at this point, ahead of any traffic, so that its discounts are applied correctly on the new platform.

**At sign-up.** Someone opens the **Claude Platform on AWS** service page in the AWS Console. The console looks for a private offer associated with the account and, on finding one, prompts for acceptance in AWS Marketplace. Questions about what the offer contains go to the Anthropic account representative. The moment of acceptance matters: whatever is consumed before it stays undiscounted, because discounts can't be applied retroactively.

**First request.** No balance has to be loaded. The platform has no prepaid credits, and payment is in arrears (postpaid) only.

**Every hour after that.** Anthropic reports the CCU quantity to AWS Marketplace. These metered amounts are pre-tax.

**During the month.** An engineer who wants to see what is driving spend opens the Claude Console, reached through the AWS Console, which gives a real-time breakdown. AWS Cost Explorer shows the CCUs in aggregate.

**Invoice.** Invoices are issued monthly. Claude usage appears on the AWS bill as a single CCU line item, and AWS Marketplace handles the tax.